A plant that wants to read its own configuration without exposing its commercial rate values gets a page listing each rate only by state, by the person who supplied it and by date. No rate figure is ever rendered there. Because the page merely renders the authoritative `## Plant context` block, changes are made by regenerating it, not by hand edits. This is the config profile page, an HTML artifact styled per `shared/artifact-style.md` and produced by the `onboarding` skill of Anthropic's Claude for Manufacturing plugin.